Over the summer, Tomás transferred schools, moved from 1L to 2L, and joined a journal. He also learned that one fall professor gives an open-book essay exam. He needs to know where each detail is stored.

The law-student plugin in Anthropic's claude-for-legal repository keeps them in two groups of the study profile, both listed by `/law-student:customize`. The **student profile** group covers name, school, year (1L/2L/3L/LLM), jurisdiction for the bar, and enrolled clinics or journals, so his transfer, year and journal go there. The **current classes** group covers class name, professor, syllabus path, exam format (closed or open book; essay, MBE or mixed) and cold-call style, so the exam detail goes there. The skill handles one change at a time, and Tomás can pick a group by name or describe each update in his own words.